Late on a Friday, the developer of a parcel-locker support bot finishes connecting Claude's traces to a monitoring tool. The bot gets little traffic at that hour, and an empty dashboard could mean either no requests or a mistyped key. He is about to fire off dummy prompts to find out.

The Claude Console has a built-in check for OpenTelemetry destinations. After a destination is saved, its page opens with a **Send test** button. Clicking it produces a message saying either that the destination received the test span or how the delivery failed.

The second half of the check happens on the other side: he should look in the observability platform for a span named `anthropic.test` and confirm that it arrived. No application requests are needed for either step.